`hello-mcp-src` is the ConfigMap that carries `hello_server.py` for the optional sample server used to test a Helm install of Claude Platform MCP tunnels (research preview). It is applied to the `mcp-tunnel` namespace together with a Deployment and a Service, both named `hello-mcp`. The Deployment uses `python:3.13-slim` and starts with `pip install --quiet mcp && python /app/hello_server.py`, and the Service exposes port 9000. The matching route in `values.yaml` is:

```yaml
gateway:
  config:
    routes:
      echo: http://hello-mcp:9000
```